To keep its database tidy, a language-tutoring chat saves only the readable text of each Claude reply and rebuilds the history from it. Follow-up messages now fail with a 400 error about blocks that "cannot be modified".

A Claude API response can hold two kinds of block for Claude's reasoning: `thinking` and `redacted_thinking`. The app should send each assistant turn back exactly as it came, both kinds included, with nothing edited, reordered or dropped from a run of blocks.

A `thinking` block carries a signature, and it carries summary text when `display` is `"summarized"`. The app must store the whole signature, since a block rebuilt without it is rejected. An empty block with a signature is still valid and goes back too. When streaming, the developer builds the message with the SDK's helper so that the `signature_delta` event is kept.